"LlamaIndex <> Claude Cookbooks" is the title of the `third_party/LlamaIndex` folder in the Claude Cookbooks repository, `anthropics/claude-cookbooks`. The folder provides six cookbooks for building large language model (LLM) applications using Anthropic and LlamaIndex, a data framework for LLM-based applications that benefit from context augmentation. In the order listed, they cover basic RAG (retrieval-augmented generation), the router query engine, the sub-question query engine, the ReAct agent, multi-document agents and multi-modal applications.